An admin for a podcast-transcript search product restricted the Claude organization to trusted networks, saved without any complaint from the page, and assumed everything was covered. Soon the production servers started failing, and a teammate at home couldn't use the Claude Console.

The safety check in IP allowlisting (beta) is narrow. On save, the settings page compares the current address of the person saving against the list, to make sure that person isn't about to be locked out. It does not check servers, teammates or an address the admin might connect from tomorrow.

A clean save thus shows only that the admin's present connection passed. The admin now adds the public addresses of the servers and the teammate's network, clicks **Save**, confirms and allows up to 15 minutes for the change to apply.